**We need `drop_block` on for a few weeks while we hunt a bug. How do we do that responsibly?**

That is one of its proper uses on the Claude API. The beta setting `prefix_mismatch_behavior: "drop_block"` drops thinking blocks that fail the prefix check (the earlier conversation changed) instead of rejecting the request. It fits measuring, a recorded stopgap during a fix, and a planned drop such as after your own summary. It should never stay on to hide a change your code keeps making. Run evals on your own workload before relying on it, and record that it is a stopgap. For each session, count the responses whose `input_transformations` has a `prefix_binding_mismatch` entry. Then fix the edit.